A connector in Claude Enterprise gives Claude access to another application that an organization uses, such as a shared drive, a wiki or a ticket tracker. With one in place, members can bring their live work context into a conversation without pasting text or uploading files. Connectors are built on MCP, an open standard. The reach that makes a connector valuable is also its risk, which is why Claude Enterprise controls connector access at three separate gates.